**Claude for Work at GitLab: general use cases**

Claude for Work, the Claude Enterprise plan, was used at GitLab for writing, brainstorming, research and problem-solving, as GitLab team members reported in Anthropic's case study of the company. Taylor McCaslin, GitLab's product lead for AI and ML tech, described the breadth of use in these words: "We are finding endless use cases for Claude. It's the most utilized new tool I've seen."